Kwame's contract-summarizing script feeds very long documents to Claude. Its code branches on why each reply ended, and he wants a separate branch for replies that ended because the model had run out of room for the conversation, so that he can split the document and try again.

A stop reason is the value that reports why a response stopped. The Anthropic TypeScript SDK added a new one for this case in version 0.114.0, released on 2026-07-23:

```
model_context_window_exceeded
```

As its name says, the value refers to the model's context window being exceeded. Kwame should upgrade the TypeScript SDK to 0.114.0 or later and add a case for `model_context_window_exceeded` wherever his script inspects the stop reason. SDK versions before 0.114.0 predate this addition.